**Q: New to the Claude API here. What does a plain text document look like when I want citations plus a side note about the document?**

Write it as a `document` block. In Python it looks like this:

```python
document = {
    "type": "document",
    "source": {
        "type": "text",
        "media_type": "text/plain",
        "data": "<document text>",
    },
    "title": "Loyalty Program Details",
    "context": "<note about the document>",
    "citations": {"enabled": True},
}
```

The raw text goes in `data`, inside a `source` whose `type` is `text` and whose `media_type` is `text/plain`. The `title` names the document, and `"citations": {"enabled": True}` turns on citations, so Claude returns the passages that support its claims. Your side note goes in `context`, which Claude can use when answering but cannot cite.